**Q: I added legacy fallback to my MCP client. Will it wrongly drop to the old handshake when it meets a server that only speaks the new protocol?**

It won't, if it follows the detection rules of Model Context Protocol revision `2026-07-28`. A dual-era client (supporting both per-request `_meta` and the older `initialize` handshake) works with a modern server and stays modern. On stdio, the client probes with `server/discover` and receives either a `DiscoverResult` or an `UnsupportedProtocolVersionError`. Over HTTP, the first modern request either succeeds or returns a modern error. A recognized modern JSON-RPC error marks the server as modern, so the client retries with a supported version instead of falling back to `initialize`.